The `archive` method of `client.organization.workspaces` takes a workspace ID and archives that Claude Platform workspace. This Anthropic Python SDK example needs Admin API credentials:

```python
import anthropic

client = anthropic.Anthropic()

workspace = client.organization.workspaces.archive("wrkspc_01JwQvzr7rXLA5AGx3HKfFUJ")

print(f"id: {workspace.id}")
print(f"archived_at: {workspace.archived_at}")
```

The workspace object that comes back includes `id` and `archived_at`. The action is permanent, and every Developer API key created for the workspace is archived within seconds of the call.